**App Attest and the request destination**

*How does Anthropic know whom to bill if my app holds no key? Also, could I use App Attest while sending traffic to my own gateway?*

Billing follows a token. With `.appAttest` in Claude for Foundation Models (the beta Swift package for Apple's OS 27 Foundation Models framework), every installation uses Apple's App Attest service to prove that it's a genuine, unmodified build of the app you registered. Anthropic responds by issuing that device a short-lived access token, and usage under the token is charged to your workspace. No API key ships in the app, and you operate no proxy.

The gateway idea won't work: App Attest authentication is available only when the app sends requests to the Claude API at `api.anthropic.com`. For your own back end, use `.proxied`.